**We run our Managed Agents sandboxes under a Helm release that isn't called `cma`. What do I swap when reinstalling the chart after GKE removed `v1alpha1`?**

These are the self-hosted Claude Managed Agents reinstall commands with the default names. Run them from the top directory of your server's release archive:

```bash
kubectl -n cma delete sandboxtemplates,sandboxwarmpools --all
kubectl -n cma delete secret -l owner=helm,name=cma
helm install cma kubernetes/chart --namespace cma -f cma-values.yaml --wait
kubectl -n cma rollout restart deployment
```

Substitute the environment's own namespace, values files, and `--set` options. The release name appears twice: after `helm install`, and in the label selector `name=cma`, which is easy to miss. The two deletes remove Helm's history and the objects that Helm can't update.

One extra flag applies in a single case. If you use Helm 4 and the original install came from the archive's Kustomize overlay, add `--server-side=false` to `helm install`.